Picture a project on Claude Models on Google Cloud (Anthropic managed) with staging and production workspaces. A skill created by a request that sets the staging ID belongs to staging, and the same rule places files, batches and Claude Managed Agents sessions. A service account with `roles/claude.user` holds that role in both workspaces, because IAM roles are granted on the project. The workspace ID decides where a resource belongs, while the project-level role decides who has access.